A maintainer of an open-source library has a pull-request helper written in Python. To be safe, the helper queues every other tool call until the test suite finishes, so even a quick look at the changelog sits behind several minutes of testing.

Async tools on the Claude Messages API remove the need for that queue, and they need no beta header of their own. Anthropic's example Python loop shows the pattern. When Claude calls the slow `run_tests` tool, the loop starts the tests and immediately answers with a running result:

```json
{
  "type": "tool_result",
  "tool_use_id": "toolu_01",
  "content": "Job 3: the tests are running.",
  "status": "running"
}
```

When Claude calls a quick tool, the loop answers immediately with a final result, even while the tests are still running. The test outcome follows later as a second `tool_result` with the same `tool_use_id`.